**When is it safe to tell a customer "your Claude requests now get zero data retention"?**

Only after four things are all true for that end customer:

1. Zero data retention (ZDR) access is on for your company.
2. You have recorded that the customer is eligible.
3. You have marked the customer as eligible on their user profile.
4. Their traffic has moved to the workspace with ZDR.

The order matters for the last steps. Wait until access is on, then mark the customer, then move their traffic. If any of the four is still pending, for example the customer is marked but their requests haven't moved yet, hold the announcement.